**Q: An old snippet I saved sends the structured output format in `output_format`. Is that still where it goes with the C# SDK?**

That snippet reflects the earlier arrangement. Version 12.3.0 of the Anthropic C# SDK, released on 2026-01-29, added support for Structured Outputs in the Messages API, and the same release migrated the message format so that it is sent in `output_config` rather than `output_format`.

When you work with 12.3.0 or later, treat `output_config` as the place where the format is sent, and read any example that uses `output_format` as following the approach from before that migration. The preceding release, 12.2.0 (2026-01-14), came before both the Messages API support and the move to `output_config`.